An engineer at a machine-parts exporter is adapting the company's Windows meeting tool so that a supplier speaking German on Zoom can be read in Japanese by colleagues. The functions for choosing languages take numbers, and he needs to know which number means what.

The Windows Meeting SDK captions guide in the Zoom plugin (anthropics/knowledge-work-plugins) lists common language IDs that work for both `SetMeetingSpokenLanguage()` and `SetTranslationLanguage()`:

| ID | Language |
|----|---|
| 0 | English |
| 1 | Chinese (Simplified) |
| 2 | Japanese |
| 3 | German |
| 4 | French |
| 5 | Russian |
| 6 | Portuguese |
| 7 | Spanish |
| 8 | Korean |

The first function says what language is spoken in the meeting, and the second picks the language to translate into. With `g_captionController` holding the `IClosedCaptionController`, his case needs 3 and then 2:

```cpp
err = g_captionController->SetMeetingSpokenLanguage(3);
err = g_captionController->SetTranslationLanguage(2);
```